**Questions and answers: the Indeed integration for Claude**

*What is it, and where is it found?*
It is an integration for searching for jobs on Indeed from inside Claude. It appears in the Claude marketplace on claude.com, and its listing has an "Add to Claude" link for adding it.

*What does it bring into a conversation?*
According to its Claude marketplace listing, the integration brings two things directly into Claude conversations: Indeed's job database and Indeed's company information. The listing presents this as a way of streamlining the process of looking for a job.

*Is it meant only for people who are actively looking for a job?*
The listing names job searching as one of three uses. The other two are career exploration and employment research.

*Which tools does it provide?*
A tool is a named function that an integration makes available to Claude. The Indeed integration lists two of them. One is `search_jobs` and the other is `get_job_details`.

*Is there a separate tool for company information?*
None is listed. Company information is part of what the listing says the integration brings into conversations, but the tool list for Indeed contains only `search_jobs` and `get_job_details`.